The Twilio plugin is an entry on the Claude plugin marketplace, found at claude.com/marketplace/plugins/twilio-developer-kit. Its listing opens with the line "Build on Twilio from Claude Code," which states what the plugin is for: letting developers work with Twilio while using Claude Code. Two components come with it. One is Twilio's skills, and the other is the Twilio docs MCP server.